**Q: I mostly study with flashcards, Socratic drills and IRAC essays rather than MBE sets. Those still count toward my claude-for-legal study plan, right?**

Right. All three feed the study plan in the claude-for-legal law-student plugin. `/law-student:flashcards` can run with the `--session <n>` option, and the results land in the plan:

```
/law-student:flashcards --session <n>
```

Completed sessions from `/law-student:socratic-drill` and `/law-student:irac-practice` also append to the plan's session history, which is the `session_history` list in `study-plan.yaml`. That list is what `/law-student:study-plan --update` re-reads when it adjusts subject weightings and fills in the upcoming daily schedule, so your flashcard, drill and IRAC work is part of the record that the plan adapts from.